Duvo, the startup that runs enterprise operations with AI agents built on Claude, had its aim stated by co-founder and CPTO Marek Paris in Anthropic's case study. "We wanted to close that gap between knowing what should happen and actually making it happen," Paris said. He set the scope of that aim as "Across every transaction, every supplier, every system." The case study describes Duvo's customers as having operations teams that know what needs doing but cannot get to all of it.